**Finding out which machine-level Claude Desktop settings an update touched**

Paths such as `inference.credential.command`, `mcp.localStdioEnabled` and `mcp.managedServers["<server name>"].toolPolicy` concern what members' Claude Desktop apps run on their machines. If an administrator's update to the deployment configuration adds, alters or removes one of them, whether for the whole organization or for a group, the Compliance API names the path and withholds the value. Query `GET /v1/compliance/activities`, find the `claude_desktop_deployment_configuration_updated` activity, and read its optional `local_execution_settings_changed` array.